**The path `/v1/compliance/organizations/{org_uuid}/user_preferences`**

In the Claude Compliance API, this path answers a `GET` request with the instructions that people saved for Claude. The `{org_uuid}` segment selects one organization, and the results cover only people who are members of that organization at the time of the call. The endpoint is in beta, and only Claude Enterprise organizations can use it. The value for `{org_uuid}` is the `uuid` that `GET /v1/compliance/organizations` returns for the organization.